Most enterprises end up running more than one path to Claude on Amazon Web Services (AWS), according to Anthropic. The paths in question are Claude Platform on AWS, Claude on Amazon Bedrock, Claude Enterprise in AWS Marketplace, and Claude Desktop on Amazon Bedrock. Anthropic matches paths to workloads, shows Claude Code live on each one, and recounts real customers' choices, the problems they were solving, and what shipped. It does so in the webinar "Enterprise Transformation with Claude on AWS: Paths to Production".